**Q: I'm setting up Claude Tag and the launch button is unavailable. I've paired Slack already. What am I missing?**

Check whether the launch step lists public channels from the Slack workspace you paired. If it does, **Launch Claude Tag** stays unavailable until you select at least one of them. When you launch, Claude joins every channel you selected, so people can tag it there immediately.

Some launch steps show no channel list at all. In that case there is nothing to select: launch Claude Tag, then open a channel in Slack and add Claude yourself with this command:

```text
/invite @Claude
```

Setup runs at `claude.ai/admin-settings/claude-tag` and requires the Owner role in a Team or Enterprise organization.